**Q: I'm new to browser automation with Claude. Some icons on my page are tiny in a screenshot. Is there a way to get a closer look at one part of the page?**

Yes, the browser toolset in the Claude beta Messages API has a `zoom` tool for this. Its input type is `BetaBrowserZoomInput`. The tool takes a region of the browser viewport and returns a screenshot cropped to that region, scaled up so that it can be inspected more closely. Small icons, buttons and text are the cases it is described as useful for. The area to crop goes in the input's `region` field, and an optional `tab_id` selects the tab.